Lars manages operations for a sporting goods seller and is about to let an assistant propose price cuts, reorders, and ad spending. He asks the platform team which boundaries will hold if the assistant suggests several modest changes that add up to a large one.

Anthropic's "A guide to the anatomy of effective commerce agents" (September 2, 2026) checks merchant agent changes the same way it checks a shopper's purchase cap: on the state that would result from the write, rather than on the request. The caps cover price movement, discount depth, restock size, and campaign budget. A list of protected fields, which no change may touch, sits alongside them, and fee fields are on it.

The guide enforces these checks in code because an agent will retry, rephrase, and parallelize. It also says to serialize writes per session.